Estate-related notes and tasks are routinely attached to a household record rather than to either spouse, which means a CRM search that checks only individual contacts can miss them without any warning. Wealthbox treats a household as a contact with an id of its own, and the list calls used for people work on it too. For that reason, Anthropic's Claude for Financial Advisors plugin, in its `estate-and-tax-brief` skill, has Claude read both the household record's notes, tasks and events and those of every person contact.